**Who sets the beta header on a vault call?**

With the Python or TypeScript SDK, calls under `client.beta.vaults.*` receive the Claude Managed Agents beta header without any action from the developer. Without an SDK, the caller writes the headers for every vault or nested credential request. An API key goes in `x-api-key` or in `Authorization: Bearer <key>`, an `anthropic-version` header accompanies it, and the beta header completes the set: `anthropic-beta: managed-agents-2026-04-01`.

```
GET /v1/vaults/{vault_id}/credentials
x-api-key: <key>
anthropic-version: 2026-10-21
anthropic-beta: managed-agents-2026-04-01
```